**Q: I know the Braze connector lets Claude create email templates and content blocks. I believe it can also look up the existing ones. Correct?**

Correct. The Braze connector for Claude lists two read tools for each of those areas in the Claude marketplace. For content blocks they are `get_content_blocks` and `get_content_block_info`. For email templates they are `get_email_templates` and `get_email_template_info`. The naming follows one pattern in both cases: a tool with a plural name and a tool with a singular name ending in `_info`. These sit beside the write tools `create_content_block` and `create_email_template`, so content blocks and email templates both have listed tools for reading and for creating.